**Q: Halfway through a long conversation, our user switches projects. Can I swap the project's memory store on the live Claude Managed Agents session?**

No. Memory stores (a beta feature that carries an agent's memory across sessions) are fixed once the session exists. You list them in the `resources` array, spelled `Resources` in the C# and Go SDKs, in the request that creates the session. Adding a store to a running session isn't supported, and neither is removing one. File resources differ here, so experience with them can mislead you.

You have two practical options. Create a new session for the second project with that project's store in `resources`, or, if you know up front which projects are likely, attach their stores at creation. One session accepts up to 8.